Thirty days is 720 hours, and that figure works as a renewal threshold for MCP tunnels on Claude Platform (research preview). Take a scheduled job on a Docker Compose host with programmatic access that calls the setup component's `renew-cert` command. With the threshold in place, a run against a server certificate that has 60 days left is a no-op, since more than 30 days remain, so a fixed schedule is safe. The flag that sets it is `--renew-before=720h`.